**How a message reaches another Claude Code session on the same computer**

Local delivery between Claude Code sessions relies on a per-session endpoint whose form depends on the platform. Native Windows uses a named pipe (messaging there needs v2.1.234 or newer), while macOS, Linux and Linux in WSL 2 use a Unix domain socket (v2.1.224 or newer). Every session with cross-session messaging enabled gets such an endpoint, unless it was launched in bare mode. Claude Code calls this endpoint the session's inbox socket.